Three of eight workers in a museum audio-guide evaluation have shown "in progress" since lunch. The runner streams each tour script from the Claude API and is meant to abort any connection that goes silent, yet that safeguard never fired.

An inactivity timer can be defeated this way, because a hung streaming connection can keep emitting keepalives indefinitely and so never looks silent. The harness needs a hard wall-clock ceiling on the total time of each case, one that ignores whether the stream appears alive. Only such a ceiling reclaims the worker slot.

What happens after the ceiling fires matters as well. The attempt is written to `errors.jsonl`, the sidecar file for attempts that produced no scorable output, and is classed as a timeout. It is never scored as a zero, since that would charge a connection problem to the model.